Hannah keeps a handwritten list of the old keys and buckets that a customer has moved away from, sorted by which one expires next. She'd rather not maintain it.

The Claude API's Google-managed data controls, a user profile's settings for Claude on Google Cloud's Agent Platform, already return such lists. The `cmek` control (customer-managed encryption keys) has `retired_keys`, and the `storage` control (customer-owned buckets) has `retired_buckets`. They hold the keys and buckets that a region has retired, ordered with the earliest `expires_at` first, so the first item is the earliest to expire.

Both arrays appear whether the control's `type` is `"enabled"` or `"disabled"`, so Hannah's script reads them even when a control is off. The endpoint is in beta:

```http
GET /v1/user_profiles/{user_profile_id}/providers/google/data_controls
anthropic-beta: google-managed-data-controls-2026-09-01
```